How can Java code tell whether an upload to the Claude Files API will expire? The answer is in the `FileMetadata` that `client.files().upload(...)` returns (Anthropic Java SDK 2.56.0 or later, no beta header). One of its methods gives back an `Optional` that holds the expiry, or holds nothing if the file has none. That method is `expiresAt()`.

```java
FileMetadata temporary = client.files().upload(
    FileUploadParams.builder()
        .file(Paths.get("/path/to/doc.pdf"))
        .expiresInSeconds(3600L)
        .build());
System.out.println(temporary.expiresAt()); // an Optional
```